**If `ANTHROPIC_API_KEY` is unset, are my keys hidden from the agent?**

*Trying a local worker on the machine that runs the quickstart stack for self-hosted Claude Managed Agents. I believe a clean shell fully protects my secrets.*

It protects one thing only. Open a new shell where `ANTHROPIC_API_KEY` isn't set, and paste the three lines from `cma-server-admin bootstrap`:

```bash
export ANTHROPIC_BASE_URL='http://127.0.0.1:8400'
export ANTHROPIC_ENVIRONMENT_ID='env_...'
export ANTHROPIC_ENVIRONMENT_KEY='sk-ant-oat01-...'
```

That keeps the server API key out of the worker's variables. Files are another matter: the agent's commands can read everything that you can, and on the quickstart machine that includes the keys in `.env`. For this experiment, prefer a disposable machine.